Two services at a furniture retailer call Claude. The newer one shows up in the company's traces. The older product-description generator, which kept its chat-completions style client, was a blind spot that the developer covered with print statements.

That older service calls Claude's OpenAI-compatible endpoint, `POST /v1/chat/completions`. On December 15, 2026, API tracing, which exports spans to an OpenTelemetry destination, began covering requests to this endpoint. The requests appear with an `anthropic.chat.completions.create` span, so the developer filters the tracing backend on that name.

The destination's content setting matters here. A destination set to Full content also receives the prompts and responses of these requests. If the retailer's destination already uses Full content, the generator's prompts and the descriptions Claude writes are sent to it along with the spans.